Before you start, check three things. Can you create federation rules, federation issuers, and service accounts in the Claude Console? Is the SWA Agent running on your workload's host? Does a node group in your SWA trust domain give the workload a SPIFFE ID? SWA here is Secure Workload Access from Idira (formerly CyberArk), and each answer has to be yes before you connect an SWA workload to the Claude API through Workload Identity Federation.